The `daily-production-report` skill in Anthropic's Claude for Manufacturing plugin treats a complete lack of breakdown diagnosis records as something other than a clear safety status. When a data drop holds none, the skill tells Claude to write "Safety status: not assessed (no breakdown diagnosis records in this drop)" once, after the lines from the lockout check. Claude is told never to write "no safety issues" and never to read an empty maintenance or quality export as meaning that nothing is open.